**I write a design spec pretty much every sprint, and I'm tired of re-explaining my template to Claude each time. Is there a way to make the setup stick in Cowork?**

Create a project from your working folder. In Claude Cowork, the working folder is the folder on your machine where you put exported Slack threads, meeting notes and screenshots; Claude reads from it and writes the assembled spec back to it. For someone who writes specs regularly, making a project from that folder keeps three things attached: your spec template, your instructions and memory. With a folder such as Design / Checkout-Redesign, you would create the project from that folder.